`auth: {}` in an `upstreams` entry of Claude apps gateway's `gateway.yaml` makes the gateway authenticate to Google Cloud's Agent Platform via Application Default Credentials (ADC) from the runtime service account. The entry's `region` field takes either `global` or a region that offers each model your developers use.

```yaml
upstreams:
  - provider: vertex
    region: <your-region>   # one that offers your models, or global
    project_id: <your-project>
    auth: {}                # ADC via the runtime service account
```